# Troubleshooting: `combined_df` Is `None` or Smaller Than Expected

**Applies to:** the data-loading step of the Claude Cookbook Python notebook "How to build a RAG system using Claude and MongoDB" (March 6, 2024), where this cell fills `combined_df` with a subset of the tech-news-embeddings dataset:

```python
from google.colab import userdata

hf_token = userdata.get("HF_TOKEN")
combined_df = download_and_combine_parquet_files(parquet_files, hf_token)
```

**Symptom: the cell prints "No dataframes to concatenate."** The helper function prints this line and returns `None` when not one Parquet file was downloaded. Only when at least one DataFrame exists does it run `pd.concat(all_dataframes, ignore_index=True)`, which joins them and gives the result a fresh index.

**Where to look:** read the lines printed above that message. Each file is requested with `requests.get(parquet_file_url, headers=headers, timeout=60)`, where `headers` is `{"Authorization": f"Bearer {hf_token}"}`. A status code of 200 leads to the content being wrapped in `BytesIO` and read in memory by `pd.read_parquet`. Every other status code produces a line that begins "Failed to download Parquet file from" and shows the URL and the code.

**What to check:** the token in that header comes from `userdata`, the `google.colab` module that gives access to environment variables stored in Google Colab secrets. Confirm that the secret `HF_TOKEN` holds your Hugging Face token, and check the URL shown in the failure line.

**Symptom: fewer rows than planned.** One Parquet file represents approximately 45,000 data points, so the expected size right after this cell is roughly 45,000 times the number of URLs in `parquet_files`. A file with a non-200 status is skipped while the others are still merged, so a shortfall of about 45,000 rows points to one failed file in the printed output.